**Spotify has moved everything into monorepos by now, hasn't it?**

Not at the time of Niklas Gustavsson's Office Hours interview with Boris Cherny. Gustavsson, Spotify's Chief Architect and VP of Engineering, said the company has a few very large monorepos (single repositories holding many projects) that it is gradually moving towards, but that thousands of small, separate repositories, which he calls polyrepos, remain. His use of Claude Code follows that split. Most of his work happens in the monorepos, where he usually has a few Claude sessions and terminals going. When he needs to dip into one of the polyrepos, he opens a more temporary Claude session.